**`ema_issuer:manage` and ordinary sign-ins**

The `ema_issuer:manage` scope belongs to express admin setup, where Claude registers a trusted issuer with a connector's server for Enterprise Managed Auth (Claude Team and Enterprise plans). The token response for that scope names the setup endpoint:

```json
{
  "access_token": "setup-access-token",
  "token_type": "Bearer",
  "expires_in": 300,
  "scope": "ema_issuer:manage",
  "ema_setup_endpoint": "https://auth.example.com/ema/trusted-issuer"
}
```

The server must refuse this scope when it appears in an ordinary sign-in. A token obtained through an ordinary sign-in must also be refused at the setup endpoint.